For an outbound request from Claude Tag to get through, it has to match a credential, a domain entry, or something in the environment's network access. Anything matching none of the three is stopped, apart from git operations and calls to the GitHub API, which go through their own GitHub proxy. Private IP ranges and cloud metadata endpoints can't be opened up by any of these settings when the environment is Anthropic-hosted. The component enforcing the rule on Claude's traffic from Slack work is Agent Proxy.